**Q: I'd guess user management is the biggest chunk of the Zoom Contact Center API. Am I right?**

A: Not quite, since Users comes second. The Zoom plugin for Claude keeps an inventory of the Zoom Contact Center API that sorts operations into tags, which are named groups of related endpoints, and Queues leads with 35 operations. Users follows with 22. Address Books and Campaigns tie at 21 each, and Inboxes rounds out the top five with 18. At the other end of the list, Messaging and SMS are the smallest tags, with only 1 operation apiece. These counts are out of 278 operations in 25 tags.